A designer who has built a design system for Claude Design and wants the whole organization to have it, or wants it made the default, needs an Owner or Primary Owner to take that step unless the designer holds one of those roles. No other role can perform those two actions. Creating the system is less restricted, since access to design systems is all it requires.